An on-call engineer at a ticket-booking company is tired of being paged at night to start every investigation from zero. He would accept help drafting a fix, provided nothing merges until a person agrees. The sre_incident_responder cookbook for Claude Managed Agents follows that order: a pager alert arrives, the agent investigates, opens a pull request (PR), pauses for human approval, and then merges.

Four primitives appear in the cookbook. They are event-triggered sessions started by a webhook, custom tools, human-in-the-loop gating (the pause where a person must approve), and Skills. The example bank of the launch-your-agent skill lists it as a good reference for ops and on-call agents, and more broadly for any "act, then wait for approval" flow.